**Integrations supported by the corporate-legal plugin**

Anthropic's corporate-legal plugin, in the GitHub repository anthropics/claude-for-legal, can work with four kinds of outside systems: virtual data rooms (Intralinks, Datasite, Box), board portals (Diligent, BoardEffect), document storage and Slack. Each is reached through a connector that the user configures. None of them is mandatory, because the core features work with file access alone. A feature whose connector is missing falls back to a manual alternative instead of failing silently.